# The Device > iOS services menu

**Device > iOS services**, in Claude Code Desktop's iOS Simulator pane (public beta, macOS), turns on services such as iCloud or push notifications that were left off to save memory. Select a service to turn on just that one; the **Some services off** button, if shown, is another starting point for this. **Turn all on** enables every service in that simulator. A service marked **On at next start** needs a simulator restart before you can use it. Turning off unused services requires Claude Desktop v19.28495.0 or later.